When an MCP client keeps a request open to receive events, the subscription and the server's state for it live exactly as long as that request: cancelling or closing it ends the subscription. The transport decides where events show up, on stdout as notifications with stdio or on the response stream with Streamable HTTP. SEP-3415 (2026-10-05, Final, Model Context Protocol revision `2026-07-28` onward) calls this push mode in the Events extension, and each subscription needs its own `events/stream` request.